Which chart reference belongs in the upgrade? A developer at a language-exchange app, correcting the identifier of a Helm-installed Claude Enterprise MCP tunnel, is tempted to grab whatever version is newest.

Use the chart version and digest that you recorded. For installs outside Argo CD whose server certificate the setup component issues, the command is:

```bash
helm upgrade mcp-tunnel \
  oci://us-docker.pkg.dev/anthropic-public-registry/charts/tunnel:<chart-version>@<chart-digest> \
  -n mcp-tunnel \
  -f values.yaml --set setup.force=true &&
  kubectl -n mcp-tunnel rollout status deployment/mcp-tunnel &&
  kubectl -n mcp-tunnel get pods -l app.kubernetes.io/component=gateway
```

The two chained `kubectl` commands follow the rollout and list the gateway pods. Prepare the command beforehand and run it immediately after removing the stored domain, since new pods can't start until setup passes. Replace `mcp-tunnel` if the install has another name. Research preview tunnels require release 3.0.0 or later.